**Q: Filling in the Console form for our EFS bucket on Google Cloud. If I pick the wrong region or name, can I edit it afterward?**

Only by starting over, so check your entries before clicking **Continue**. For customer-owned storage in Enterprise Frontier Safeguards (EFS, in beta), the Claude Console's **Connect storage** dialog takes three values: your Google Cloud project's number (verify it if it's prefilled), a new bucket name that's unlikely to be in use, and a **Google Cloud region**, where you keep the default `us-east5` or select another supported region.

After **Continue**, changing any of the three means deleting the storage destination, which is the Console's name for Anthropic's record of your bucket, and connecting it again.